# How to find, test and register an Idira SWA issuer for the Claude API

Workload Identity Federation lets a workload with an Idira Secure Workload Access (SWA) identity obtain an Anthropic access token. Anthropic needs your trust domain's issuer URL and must be able to fetch its public keys.

**1. Request the trust domain.** Put your tenant subdomain in place of `acme`, your trust domain name in place of `prod.example.com`, and a Secrets Manager access token in `TOKEN`.

```bash
curl -sS "https://acme.secretsmgr.cyberark.cloud/api/swa/trust-domains/prod.example.com" \
  -H "Authorization: Token token=\"$TOKEN\"" \
  -H "Accept: application/x.secretsmgr.v2+json"
```

**2. Derive the issuer URL.** Read `jwt.discovery_endpoints.oidc_discovery_url` from the response and strip the trailing `/.well-known/openid-configuration`. What remains is the issuer URL.

**3. Test reachability.** From a machine outside your network, and without credentials, fetch the OpenID Connect (OIDC) discovery document at the full `oidc_discovery_url`:

```bash
curl -sS "https://acme.secretsmgr.cyberark.cloud/api/swa/trust-domains/prod.example.com/.well-known/openid-configuration"
```

The `issuer` field must equal your issuer URL exactly. Next, request the address in `jwks_uri` and confirm that `keys` has entries.

**4. Register the issuer.** In the Claude Console, open the Workload identity page at `platform.claude.com/keys/workload-identity`, click **Connect workload**, choose **New provider**, then **Custom OIDC**. Register the issuer in `discovery` mode:

```json
{
  "name": "swa-prod",
  "issuer_url": "https://acme.secretsmgr.cyberark.cloud/api/swa/trust-domains/prod.example.com",
  "jwks": { "type": "discovery" }
}
```

The wizard covers all three resources that the workload needs: this federation issuer, a federation rule and a service account. When it finishes, it displays a test snippet whose IDs you should copy for the workload's configuration. The Admin API takes the same values.